The request limits for Agent Skills on the Claude API include a count and a size. Agent Skills are folders of instructions, scripts and resources that a Messages request lists in its `container` parameter, and one request can list at most 20 of them. The maximum Skill upload size is 30 MB, measured across all files combined and in uncompressed form.